**When is a missing inclusion proof for an Access Transparency event worth escalating, and when do I just wait?**

Start from what the index means. `transparency_log_leaf_index` on an Activity Feed event is a pointer, not a proof, so verify inclusion before treating the event as committed in the transparency log (beta). You fetch the proof from the Compliance API with `GET /v1/compliance/transparency_log/inclusion?leaf_index={index}`.

A `404` for an index you read off a served event is transient: the latest signed checkpoint does not cover that position yet, so retry after a short delay. Escalate when the index is present and its inclusion proof still cannot be fetched long after a covering checkpoint should have been published.